**Q: Need ideas. What everyday things do people bring to Claude?**

Claude 101, the Claude Academy course on Anthropic's AI assistant Claude, suggests several everyday tasks:

- Sorting out what matters in today's inbox.
- Building a timeline for a cross-country move.
- Planning a week of dinners for a household full of picky eaters.
- Getting personalized help with a challenging class you're trying to ace.
- Finding a business idea to get a dream in motion.

These examples cover work, home, school and personal ambitions. Your own list may look different, since Claude can collaborate on what you care about whether it's big or small.